Plan-specific detail was what separated the models when the insurance platform Newfront tested AI on difficult benefits questions. Anthropic's case study reports that one model drew on the particulars of individual client plans, handled complex insurance terminology and explained it in terms that employees could follow, while the others answered generically. That model was Claude; the case study gives no version for it.